Under **Credential vaults** in the Claude Console's Create session dialog box, remove every vault that the Claude Managed Agents session does not need. If one remains, select the checkbox confirming that you are authorized to use it, then click **Create session**. To test a server attached through an MCP tunnel (research preview on Claude Platform), ask the agent to use one of that server's tools. A working connection produces a tool call and then the result of that call.